**What happens after an earlier turn is rewritten**

Suppose an application edits an old turn and then sends the conversation, with its `thinking` blocks, back to Claude Mythos 5.2 or Claude Haiku 5.5. These models, like the others with preserved thinking, have their reasoning tied to the conversation that produced it, and the Claude API finds that blocks past the edit no longer fit what was sent. One of two things follows. Losing the reasoning that came after the edit point is the outcome called `drop_block`, and failing the request itself is the outcome called `error`.